**My computer use agent sometimes clicks at coordinates that make no sense, and the response shows no thinking text to explain it. How can I see the reasoning?**

Ask for summarized thinking. Mistaken or hallucinated coordinates are a known limitation of Claude's computer use tool, and the summarized thinking output can help you follow the model's reasoning and spot potential issues.

The missing text is expected on models that support the `computer_toolset_20260801` toolset, such as Claude Opus 5.6 and Claude Sonnet 5, because they omit thinking text by default. To get it, set this field on the thinking configuration in your request:

```json
"display": "summarized"
```

You can then compare the summary with the coordinates in the action that went wrong.